**Can editing a widget or changing connectors erase my entries?**

Both can. A custom Claude for iOS widget (in beta on Pro, Max, and Ultra) loses the counts, lists, and other data you entered when you:

- Disconnect or turn off an app the widget uses
- Disconnect or turn off an app its scheduled task uses, if Claude listed that app in the widget
- Take back the widget's access to an app
- Ask Claude for a change that adds a site or more access
- Ask Claude for a change that removes a connected app, your location, Claude, or content from a scheduled task or a chat

For example, asking Claude to pull in a new website clears a list you built up in that widget.